The compiler rejects `client.beta.agents` in a Java service that schedules crews for a ferry operator. The developer copied the line from a teammate's TypeScript script, where it works without complaint.

Nothing is missing from the Anthropic Java SDK. The path to agents in Claude Managed Agents, which the SDKs support in beta, is written differently from one language to another. Java uses method calls, so the correct form there is `client.beta().agents()`.

| Anthropic SDK language | Path to agents |
| --- | --- |
| Java, Rust | `client.beta().agents()` |
| Go | `client.Beta.Agents` |
| PHP | `$client->beta->agents` |
| Python, TypeScript, Ruby | `client.beta.agents` |

The copied line would have carried over unchanged to Python or Ruby, since those share the TypeScript spelling. Go capitalizes both parts, PHP uses arrows, and Rust matches Java. The ferry developer adds the parentheses and looks up the method signatures in the Java SDK repository.